**Counting respondents, not intensity, in survey themes**

A handful of strongly worded comments in an engagement survey can look like a major theme even when few employees share the concern. To have Claude Cowork give more weight to topics that many different respondents mentioned, put the weighting method into the prompt. The wording that does this asks Claude to "separate loud-minority comments from broad signal," which ties a theme's weight to its number of distinct respondents.